B12 Website Generator is a plugin listed in the Claude marketplace at claude.com/marketplace/plugins/b12-website-generator. Powered by B12, it uses AI to generate a website, design it, write its code and write its copy. B12's listing claims that the result is a professional, engaging and user-friendly site, created in seconds. The contact address given for the plugin is hello@b12.io.